The Incidents section of the `oncall-handoff` report template, in Anthropic's claude-tag-oncall plugin, admits an event only if it had a high-urgency page or a formal declaration, and nothing else qualifies. Each incident gets one block, and the blocks run newest first. A block has four lines. The template says that if a fifth line is needed, "the incident deserves a postmortem, not a longer block."